A quality-improvement analyst looking for gaps in care wants to know at a glance how much of her request a note could answer. Counting rows by hand is slow, and a bare total of blanks wouldn't tell her why they are blank.

Anthropic's clinical-note-extract skill, from the healthcare plugin in the anthropics/healthcare GitHub repository, tells Claude to put a completeness line below its review table. The line counts the fields requested, the fields populated and the fields left null, and breaks the nulls down by reason. The skill's example reads:

"12 requested · 9 populated · 3 null (2 not mentioned, 1 redacted)"

From a line like this, the analyst learns that nine of twelve variables have values, two were never mentioned in the note, and one was redacted. The reasons in parentheses match the null statuses shown in the table's rows.